**Who writes what when Claude waits: the wait tool in three steps**

Async tools on the Claude Messages API (Claude Opus 4.8 and newer, no beta header of their own) let a slow custom tool keep working after the application has answered its call with `status: "running"`. The wait tool handles the idle time, and the application and the model each write part of the exchange. The example uses `claude-opus-5-6` and a test call with ID `toolu_01` that is still running.

**1. The application declares it.** The entry goes into `tools`, in the same array as custom tools like `run_tests`, and has two fields:

```json
{ "type": "wait_20261101", "name": "wait" }
```

**2. The model calls it.** Here `claude-opus-5-6` writes a sentence for the user and then a regular `tool_use` block. The block has a fresh ID and, in this exchange, an empty input:

```json
{ "role": "assistant", "content": [
  { "type": "text", "text": "The tests are running." },
  { "type": "tool_use", "id": "toolu_02", "name": "wait", "input": {} }
] }
```

**3. The application answers it.** No request is open while the tests run; the `wait` call stays unanswered. When they finish, one `user` message can hold both replies:

```json
{ "role": "user", "content": [
  { "type": "tool_result", "tool_use_id": "toolu_02", "content": "A result arrived." },
  { "type": "tool_result", "tool_use_id": "toolu_01", "content": "227 passed, 1 failed: test_login" }
] }
```

Two calls get two blocks, each addressed by its own `tool_use_id`. The wait call receives a short notice, and the pass and fail counts go to the `run_tests` call that produced them.

A loop shouldn't count on step 2: the model may call other tools or end its turn while the tests run.